**Key points to a workspace ID that isn't in my list**

*So I'm building a report of our Claude API keys with workspace names next to them, and a few keys have a `scope.workspace_id` that `workspaces.list()` never returned. Did I miss a page?*

Those keys belong to the default workspace. The Admin API's `client.beta.organization.workspaces.list()` doesn't return the default workspace, so an ID absent from the list identifies it. Paging isn't the cause, because iterating a list call in the Python SDK fetches every page. Give the lookup a fallback:

```python
workspace_names = {w.id: w.name for w in client.beta.organization.workspaces.list(limit=1000)}
for key in client.beta.organization.api_keys.list(status="active", limit=1000):
    if key.scope.type == "workspace":
        where = workspace_names.get(key.scope.workspace_id, "Default")
    else:
        where = "(organization)"
    print(key.name, where)
```

The `else` branch labels keys that aren't scoped to a workspace.